Tomás is writing a small internal HTTP client for his agency, and his code review checklist asks him to list every header that the client may send when it registers a new agent. He is calling Create Agent, the beta Managed Agents endpoint of the Claude API at `POST /v1/agents`.

Three headers are defined for it. The first is `anthropic-beta`, which must carry `managed-agents-2026-04-01` because the endpoint is in beta. The other two, `anthropic-version` and `anthropic-workspace-id`, are optional and each takes a string.

Tomás therefore hard-codes the beta value and exposes `anthropic-version` and `anthropic-workspace-id` as optional string settings, which the client adds to the request only when someone on the team fills them in.